Claude Opus 4.5, though deprecated, has a higher base price than three of the four current Claude models. Ranked from highest to lowest, input / output per million tokens:

1. Claude Fable 5.2: $8 / $40
2. Claude Opus 4.5: $5 / $25
3. Claude Opus 5.6: $4 / $20
4. Claude Sonnet 5.6: $2 / $10
5. Claude Haiku 5.5: from $0.10 / $0.50

Claude Fable 5.2 is the sole current model priced above it.